# Where zero removes a limit, and where it isn't allowed, on self-hosted Claude Managed Agents

A value of `0` doesn't have one meaning across the limits of a self-hosted Claude Managed Agents server. For some settings it lifts the cap, and for others it's outside the permitted range.

Two of the settings covered here treat `0` as "no limit." The first is `limits.max_streams_per_session` (`CMA_LIMITS__MAX_STREAMS_PER_SESSION`), the number of event streams that clients can hold open on each server for one session and its threads. At its default of `64`, an attempt to open a 65th stream returns a `429` error. The second is `limits.max_active_sessions` (`CMA_LIMITS__MAX_ACTIVE_SESSIONS`), which caps the sessions that run a turn at once, also at `64` by default. It works only with `store.backend: memory`.

The setting that limits turns under `store.backend: postgres` behaves differently. `scheduler.max_concurrent_turns` (`CMA_SCHEDULER__MAX_CONCURRENT_TURNS`) counts turns per server, defaults to `128`, and has a minimum of `1`. A team that moves from `memory` to `postgres` can't carry a `0` across.

Subagent threads always have a cap too. `limits.max_live_subagent_threads` ranges from `1` to `4000`, with `25` as the default per session. Each thread counts until it's archived or terminated, whether or not it's idle, and an agent whose session is at the limit can't start another subagent.

Finally, `limits.event_stream_idle_timeout` (`CMA_LIMITS__EVENT_STREAM_IDLE_TIMEOUT`) must be greater than zero. It's the time that a client's event stream can pass without an event before the server closes it, `10m` by default. To keep quiet streams open longer, set a longer duration.